**How the suggested timing block presents `advisor`**

`advisor`, in the timing block Anthropic suggests for coding system prompts with Claude's beta advisor tool, is described as backed by a stronger reviewer model. It takes no parameters, and the conversation history is forwarded automatically. The block has the executor model orient itself first, for example by finding files, and then call `advisor` before substantive work: writing, editing or declaring an answer. Further calls belong when the executor is stuck, is considering a change of approach, or believes the task is complete.